Trying a different model for a single run in Claude Managed Agents can be done on the session, the stateful interaction that references an existing agent by ID. The same applies to a changed system prompt or another set of tools. The developer overrides `model`, `system` or `tools` for that session, and the new value applies there and nowhere else. Other sessions are not covered by the override.